**Q: I'm new to freelancing and bill some clients once and others regularly. What kinds of invoices can I make with the Bonsai plugin for Claude?**

Three kinds: one-off, recurring and subscription invoices. The Bonsai plugin's invoicing feature also lets you add line items, the individual charges on an invoice, and bill time that you have tracked. With Bonsai connected to Claude, you ask in plain words. The request that Bonsai suggests in its Claude marketplace listing is "Invoice Acme for 10 hours at $150." According to Bonsai, invoices are ready as soon as the work is done.